A configuration stored in two spots would have left an urgent, client-requested product change incomplete, according to the Claude Tag guide for startups. An engineer had laid out the fix in Slack, and Claude, instead of only following the directions, pointed out that further changes were required. "It caught duplicated configuration, the kind of thing humans lose track of," said principal AI engineer Sameer Bansal. The episode took place at Valence, the company behind the AI coach Nadia, which works with the world's largest employers.